**Loading a long prompt into the cache without a reply**

Dmitri develops a tool for a board game publisher that asks Claude questions about a long rulebook. To get the rulebook cached ahead of time, he sends a throwaway request saying "reply with OK" and discards the answer.

The Message Batches API on Claude Platform (beta endpoint `POST /v1/messages/batches`) has a direct way to do this. In a request's `params`, `max_tokens` is the maximum number of tokens to generate, and its minimum value is `0`. Setting it to `0` populates the prompt cache without generating a response:

```json
{"max_tokens": 0}
```

Dmitri keeps the rulebook in the request, drops the "reply with OK" instruction and sets `max_tokens` to `0`. His code should not look for generated text from that request, because none is produced.